**Worked example: improving a thin answer in Claude enterprise search**

Priya's company is on a Claude Team plan (enterprise search is also available on Enterprise plans). In the "Ask Your Org" project, which searches her connected work apps, she types "Find information about the product launch". The answer seems incomplete.

She starts with her connectors, the integrations that link Claude to each service. Incomplete results call for confirming that the relevant services are connected, that authentication succeeded with each, and that she has permission to access the content in the original systems. It turns out that she never connected Google Drive. She clicks "Connect" in the project's Instructions section and allows access to the tool shown in the modal.

Next she clicks "Search and tools" in the lower left, where specific connectors are enabled or disabled, and notices that Slack is switched off. She enables it. Because such changes apply to new conversations in the project, she opens a fresh one.

Her rewritten prompt names its sources: "Search Slack and Google Drive for discussions about the Q4 product launch." That single request also combines two sources. She adds a date range in a follow-up, limiting it to last week's discussions. For the full launch history, she breaks the work into steps, asking Claude to search one source at a time and then synthesize the findings.

Had a connected tool refused to work at all, she would have verified its authentication status in Settings > Connectors and tried disconnecting and reconnecting it.